**Q: We're turning our Claude Agent SDK prototype into a multi-user app, one conversation per user. It uses `continue: true` in TypeScript today. Can we keep that?**

No, switch to `resume`. Continue selects the most recent session in the current directory, which works for an app that runs one conversation at a time. With a session per user, the most recent one is not necessarily the one belonging to the user who just sent a message.

The `resume` option is required whenever an app has multiple sessions, and also whenever you want to go back to a session that isn't the latest. Capture each session's ID, keep it associated with its user, and pass that ID to `resume` in the `query()` options when the user returns.